Each time vehicles move without a spotter, a logistics yard's safety lead on a construction project repeats the same chain of chores, and she wishes the chain would start itself the next time the pattern appears. Anthropic's case study of Presien calls this capability, the end-to-end agentic workflow, the biggest leap in Presien's /loop platform. A safety manager issues a single instruction for a complex, multi-step task, and Claude executes the full sequence. The workflow can also be saved as a repeatable agent. That agent runs continuously, is able to recognize a repeat scenario, and deploys the workflow when it does. Presien supplies the underlying detections from computer vision models running on construction and mining machinery.